**Q: I've never run structured interviews. What would the interview guide from the job-post-builder skill contain?**

Going by the worked example for job-post-builder, a hiring skill in Anthropic's Small Business plugin, the guide follows `interview-guide-structure.md`. It opens with a one-paragraph role summary reminding interviewers what they are assessing. A stage map comes next, listing each stage, each interviewer and each competency. Every interview stage then gets its own section; in the example's made-up Senior Product Manager hire, the three stages are a recruiter screen, a hiring manager deep-dive and a panel of two senior PMs. The guide finishes with a scoring rubric and a debrief guide. The example names the file `Senior-PM-Interview-Guide.docx`.